**Q: I thought Claude Managed Agents wasn't supported on Amazon Bedrock from the Go SDK. Still true?**

A: That belief is out of date. The Anthropic Go SDK (anthropic-sdk-go) added support for Claude Managed Agents on Amazon Bedrock in version 2.17.0, released on 2026-12-01. If your project is pinned to a version before 2.17.0, upgrade to that release or a later one to get the support. The same release also brought a new error code, `storage_not_ready`, and added `MaxConcurrentCalls` to the session tool runner and the environment worker, a setting that lets the calls of different session threads run concurrently.